PR Steward's default instructions cover how the Claude Code agent handles failing checks, review comments, and the base branch on GitHub pull requests. They are instructions to Claude, so they describe what PR Steward aims to do. A repository can change most of these defaults, though not all, for everyone's pull requests: save instructions at `.claude/skills/steward/SKILL.md` in that repository.